The `compaction` block is the content block that the Claude API returns when its `compact_20260112` context edit (beta `compact-2026-01-12`) fires and summarizes a conversation. The client serializes this block back into the conversation in the following shape, written in Python, where `block` is the compaction block from the response:

```python
{"type": "compaction", "content": block.content}
```

On the next request the API drops everything that comes before the block, and the agent continues from the summary.